**Q: I'm modelling the Claude API's spend limit types by hand. What shape does the outcome of an increase request take?**

It is a union of two variants. The Claude API's `SpendLimitIncreaseRequestResolution` type describes how a spend limit increase request was resolved:

```
SpendLimitIncreaseRequestResolution = SpendLimitIncreaseRequestDecisionResolution or SpendLimitIncreaseRequestAutoApprovalResolution
```

A resolution is therefore either a `SpendLimitIncreaseRequestDecisionResolution` or a `SpendLimitIncreaseRequestAutoApprovalResolution`. The resolution is `auto_approval` when the request was approved automatically under the organization's auto-approval setting, and `decision` in every other case. In the `IncreaseRequestApproveResponse` object, the type is used by the `resolution` field, which is `null` while the request is pending. A separate type, `SpendLimitIncreaseRequestResolvedBy`, says who approved or denied the request.